**Q: Vendor questions in `/legal-response`: what's covered, and what goes in the reply?**

In the Legal Productivity Plugin from Anthropic's knowledge-work-plugins repository, the legal-response skill splits vendor legal questions into five sub-categories: contract status inquiry responses, amendment request responses, compliance certification requests, audit request responses and insurance certificate requests.

A template for these replies should reference the applicable agreement, give a specific response to the vendor's question, state any required caveats or limitations, and set out next steps and a timeline. The category is invoked with `vendor` or `vendor-question`:

```
/legal-response vendor-question
```

The skill treats the result as a draft for the user to review before sending, and it does not provide legal advice.